**Which limit wins for a given member**

When a member has both a personal limit and a group limit, the personal one applies, whether it is larger or smaller than the group's. The organization-wide limit still stands above both as a hard ceiling. A member with no limit set anywhere, neither individually nor on any group they belong to, has uncapped spend. These are the precedence rules for spend limits on Claude Enterprise.